When a call to Claude in Microsoft Foundry needs investigation, support teams may have to find it in both Anthropic's systems and Azure's. The HTTP response headers hold identifiers meant for this kind of tracing and debugging. A support message should include two of them together, not just one: `request-id` and the Azure API Management value `apim-request-id`.